**videosdk-zoom-ui-toolkit-react-sample and videosdk-auth-endpoint-sample**

videosdk-zoom-ui-toolkit-react-sample and videosdk-auth-endpoint-sample are two official Zoom sample repositories under github.com/zoom. The Zoom plugin's Video SDK framework-integrations guide, in anthropics/knowledge-work-plugins, lists them in its table of official samples. The first is the sample for the UI Toolkit with React, and the second is the Auth Endpoint sample. Each one is listed on its `main` branch.